# Thinking, Effort and Knowledge Dates Across the Claude Lineup

Context size does little to separate Claude Fable 5 from the current models. Fable 5, Fable 5.2, Opus 5.6, Sonnet 5.6 and Haiku 5.5 all have a 1M-token window and a 128K maximum output. The differences lie in thinking, default effort, knowledge and price.

**Thinking.** Adaptive thinking leaves the amount of thinking to the model, under the guidance of the effort parameter. It differs from extended thinking, the mode on earlier models in which a developer sets `budget_tokens` by hand. Adaptive thinking is always on for Claude Fable 5, Fable 5.2, Opus 5.6 and Sonnet 5.6. Claude Haiku 5.5 has adaptive thinking without the always-on designation.

**Effort.** On the Claude API, both Fable models default to `high`, while Opus 5.6, Sonnet 5.6 and Haiku 5.5 default to `medium`. A request that omits effort keeps the same default when it moves from Fable 5 to Fable 5.2, and gets a different one when it moves to Opus 5.6.

**Knowledge.** A reliable knowledge cutoff is the point up to which a model knows the most and knows it most dependably. Claude Fable 5 has the earliest of the five, January 2026, which is also its training data cutoff. Fable 5.2 and Haiku 5.5 reach June 2026, and Opus 5.6 and Sonnet 5.6 reach October 2026.

**Price.** Per million input / output tokens, Fable 5 costs $10 / $50 and Fable 5.2 costs $8 / $40. Opus 5.6 is $4 / $20, Sonnet 5.6 is $2 / $10, and Haiku 5.5 starts from $0.10 / $0.50.